`archived_at`, `created_at` and `updated_at` are read-only String attributes of the `anthropic_beta_vault` data source in the Anthropic Terraform provider, which is in public beta. The data source retrieves a vault that stores credentials for agents to use during sessions. `archived_at` tells when the vault was archived and is null if it is not archived. Both `created_at` and `updated_at` are timestamps in RFC 3339 format.

```hcl
data "anthropic_beta_vault" "example" {
  vault_id = "<vault identifier>"
}

output "vault_created_at" {
  value = data.anthropic_beta_vault.example.created_at
}
```